The `/pre-meeting` skill of Claude for Financial Advisors handles each position according to what the analytics platform's security search returns. A `unique` resolution proceeds by its CUSIP, the 9-character security identifier. An `ambiguous` or `none` resolution is never guessed and never silently dropped. For those, Claude is told to offer the advisor two options: a proxy security that the advisor names, or explicit exclusion, with the portfolio total visibly adjusted down by that position's value. Claude then says which option it is proceeding with.